`server.go` and `hub.go`, both in `internal/sessions/web/` of the anthropics/anthropic-cli repository, implement the wire protocol behind the browser viewer that `ant beta:sessions connect --web` serves. This protocol is what the viewer expects from the `ant` CLI process, and it has three parts: the injected config, the SSE frames and the send bodies. `internal/sessions/web/server.go` handles the config and the send bodies, while `internal/sessions/web/hub.go` handles the SSE frames.